A bakery's order-confirmation writer has pytest tests with stubbed Claude replies, and the stubs went quiet on the `anthropic` Python SDK 1.x. The developer tried redirecting the HTTP library from inside a test file, which was too late in startup.

SDK 1.x uses `httpx2`, so `respx` and `pytest-httpx`, which patch `httpx`, need `httpx2.alias_httpx()` to run before they and the test modules load. An early pytest plugin does that.

```python
# tests/_alias_httpx.py
import httpx2

httpx2.alias_httpx()
```

```toml
# pyproject.toml
[tool.pytest.ini_options]
addopts = "-p tests._alias_httpx"
pythonpath = ["."]
```

After the call, `import httpx` and `import httpcore` resolve to `httpx2` and `httpcore2`. If `addopts` already has a value, `-p tests._alias_httpx` is merged into it, and the existing options stay. Projects that keep pytest settings in `pytest.ini`, `setup.cfg` or `tox.ini` use the equivalent entries there.